**Q: What does the eval-audit-and-sweep audit actually cover?**

The audit checklist of the eval-audit-and-sweep skill, from Anthropic's "Picking the Right Model" workshop materials, groups its checks into four areas, each tied to a question:

- **Task design:** are the questions right?
- **Harness design:** is the scaffolding right?
- **Metrics hygiene:** are cost and latency being measured correctly?
- **Grader design:** is the scoring right?

These checks are written as direct instructions to Claude. For each one, Claude is told to look at the eval's actual code, config and data, and not just its README.